**Q: I'm new to this area and came across Intuit's phrase "financial system of intelligence." What does Intuit mean by it, and where does Claude fit?**

Intuit used the phrase in a testimonial in Anthropic's article "Building commerce agents with Claude." The company said it is creating a "financial system of intelligence" by combining frontier AI reasoning, including Claude, with its proprietary data, capabilities, intelligence and human expertise. Claude is therefore one of several ingredients. Intuit noted that millions of consumers, businesses and accountants run their finances on Intuit. Working with partners like Anthropic, it said, it is building highly personalized experiences that give customers a clear understanding of what is shifting in their business and why, so that they can act with confidence.